Marta, a freelance translator, has spent a year teaching another AI assistant her clients' terminology and her preferred tone. She wants to try Claude but dreads explaining everything again, and she also wants to be able to leave with her context later.

Claude's memory import and export features cover both directions. Import brings memories from another AI provider into Claude through a built-in flow: she exports her context from the old service as text, pastes it into Claude and clicks "Add to memory." Export takes Claude's memory out, either as a backup or for migration to another service.

Imports work on the web and Claude Desktop for Free, Pro, Max, Ultra, Team and Enterprise plans, except Enterprise organizations on the legacy memory experience. They are experimental, so Claude may not always incorporate imported memories successfully.